Context comes first, key info follows, and a call to action closes: that is the recommended order for a Slack announcement. How formal any message sounds should depend on the channel it is posted in, with `#general` usually calling for more formality than `#random`. The two recommendations come from `slack-messaging`, a skill on writing Slack messages in the partner-built Slack plugin of the anthropics/knowledge-work-plugins repository.